The default workspace of a Claude Console organization has no ID value in reports from the legacy Usage and Cost API. Usage and costs attributed to it are returned with `workspace_id` set to `null`. This applies to usage from `/v1/organizations/usage_report/messages` and to costs from `/v1/organizations/cost_report`, the two Admin API endpoints that make up the legacy API.